Approvals, code ownership and caution that builds up are three of the places where prompting Claude Fable 5.2 or Claude Mythos 5.2 departs from prompting earlier models. A developer on either model also has differences to review in subagent delegation, final reports, safeguard refusals, user-facing progress updates, effort calibration and finishing long tasks, along with prompts and harnesses designed for earlier models. Anthropic collects all ten topics in one guide for both models, "Prompting Claude Fable 5.2."